**Q: Between the summary and the comparison table, what does the estate-and-tax-brief skill actually put in the file?**

Three sections fill that space in the brief produced by this skill from Anthropic's Claude for Financial Advisors plugin. Since We Last Met recaps what was discussed and what has been actioned. Document status lists the key estate documents and whether each is signed/executed, together with any observations internal to a single document. The Prior-year tax look-back gives the tax figures, attributing each one to the return or report it came from, and it shows rates alongside their tax dollars and income basis.